**I'm new to this. When I add my MCP server to Claude Code, does it copy my server's code somewhere? And do I have to leave the server running in another terminal?**

No to both. What `claude mcp add` writes, whether to `~/.claude.json` in your home folder or to `.mcp.json` in the project's root folder, is the command that starts the server, for example `uvx --from "mcp[cli]==2.4.0" mcp run /path/to/server.py`. Whenever you begin a session in a project where that server is set up, Claude Code executes the saved command on your computer. The server then stays up until you exit Claude Code, and the next session launches it again.